An IT administrator is writing onboarding notes for staff moving to Claude from another AI assistant. Employees keep asking whether they can bring along what the old tool learned about them, and one contractor only has a Free account.

Memory import, which brings memories from another AI provider into Claude, is available on the Free, Pro, Max, Ultra, Team and Enterprise plans, so the contractor is covered. The notes should direct people to Claude on the web or Claude Desktop, the two places where imports are offered.

One exception matters for company accounts: memory imports aren't currently available for Enterprise organizations that use the legacy memory experience, the older version of memory from chats. Seeing Memory under Settings > Capabilities is one sign of being on legacy. The feature is also experimental and may not always incorporate everything imported.